**Q: Does the Claude Tag connect form change depending on which Datadog site I pick? And do I have to look up a URL to allow?**

The form is identical for every Datadog entry, with three fields. **Claude's API key** takes the API key from Datadog. **Claude's application key** takes the Datadog Application key; the form marks it optional, but add it so Claude can read metrics, monitors, and dashboards. **Allowed websites** comes preset to the API host of the entry you chose, such as `api.us5.datadoghq.com` for Datadog (US5), so there's no URL to look up.